To keep its chat history tidy, a home-renovation planner stores only the visible text of each reply. When the homeowner asks a follow-up, the app rebuilds the conversation from those saved strings. Whatever else came in the response was thrown away or trimmed.

On Claude Fable 5 and Claude Mythos 5, that cleanup step conflicts with the guidance given at their June 9, 2026 launch. In multi-turn conversations on the same model, thinking blocks were to be passed back unchanged. Thinking blocks are the parts of a response tied to the model's thinking, and adaptive thinking was always on for both models.

The planner should save each assistant reply whole and resend its thinking blocks exactly as received, without editing, shortening or removing them. They may look like they hold nothing to read, since `thinking.display` defaulted to `"omitted"` on both models, but they still go back unchanged.